Kwame's company reaches Claude through Claude Platform on AWS, and his shell already holds AWS credentials. A teammate sent him a command for viewing batch jobs that uses an Anthropic API key and `api.anthropic.com`, which does not match his setup.

On Claude Platform on AWS, the List Message Batches request goes to a regional `aws-external-anthropic` host, is signed with AWS SigV4 (AWS request signing, handled here by curl's `--aws-sigv4` option), and names the workspace in the `anthropic-workspace-id` header:

```bash
curl https://aws-external-anthropic.$AWS_REGION.api.aws/v1/messages/batches \
    -H 'anthropic-version: 2026-10-21' \
    --aws-sigv4 "aws:amz:$AWS_REGION:aws-external-anthropic" \
    --user "$AWS_ACCESS_KEY_ID:$AWS_SECRET_ACCESS_KEY" \
    -H "x-amz-security-token: $AWS_SESSION_TOKEN" \
    -H "anthropic-workspace-id: $ANTHROPIC_AWS_WORKSPACE_ID"
```

The access key and secret go in `--user`, and the session token goes in `x-amz-security-token`.